Naming an upload after the date or the reviewer produces an invalid answer to a Safety Case, an investigation request from Anthropic in Enterprise Frontier Safeguards (beta). The name has to be the case's own `rvc_` ID plus `.json`, and the JSON inside must repeat that ID in `case_id`. In Amazon S3 the object goes under `review-responses/`, while Google Cloud Storage puts the organization folder first: `<organization ID>/review-responses/<case_id>.json`. This object is the response file, which lets a team reply without using the Safety Cases API.